Suppose a Pro subscriber reopens a chat started with Claude Haiku 4.5 and sends a new message after October 29, 2026. A different model can be chosen whenever the subscriber likes, but otherwise the reply comes from Claude Haiku 5.5. The same applies on Free and Max plans, because Haiku 5.5 replaced Haiku 4.5 in the model selector on that date.